A hard disqualifier, in the customer-inquiry-intake skill of Anthropic's Claude for Manufacturing plugin, is a problem such as the wrong process entirely, a part outside the plant's size envelope, or a certification the plant does not hold. When one is found, the skill has Claude return a no-bid recommendation with its specific reason before any questions go to the customer. Only the automated sequence stops. The inquiry itself stays open, and the estimator can override the stop and proceed.